**Storing an instruction for the agent in a deployment**

An agent that runs autonomously can have its instruction, such as compiling yesterday's orders into a report, stored with its deployment. The instruction is written as a user message event with text content:

```json
{"type": "user.message", "content": [{"type": "text", "text": "Compile yesterday's orders into report.md."}]}
```

In the Claude Managed Agents beta of the Claude API, an event like this belongs in the deployment's `initial_events` array.